**`ReviewRemovalListsVersions` and `ReviewRemovalDeletesVersions`**

This pair of statements gives the review role its removal permissions in the Amazon S3 Terraform file for Enterprise Frontier Safeguards (EFS). With the source identity `anthropic-efs-review-removal`, the role can list versions and delete them permanently under three prefixes:

```hcl
{
  Sid    = "ReviewRemovalDeletesVersions"
  Effect = "Allow"
  Action = "s3:DeleteObjectVersion"
  Resource = [
    "${local.bucket_arn}/review-cases/*",
    "${local.bucket_arn}/review-summaries/*",
    "${local.bucket_arn}/review-notices/*",
  ]
  Condition = { StringEquals = { "aws:SourceIdentity" = "anthropic-efs-review-removal" } }
},
```

`review-responses/*` is left out. The role's object read, write and `s3:ListBucket` statements all exclude this identity. The excerpt is review-only; customers run just the **Connect storage** dialog box's file.